**Chaining operations in the MCP Inspector**

Chaining operations in the MCP Inspector means running one tool after another to verify that a Model Context Protocol (MCP) server works. For instance, a developer replaces text in a document with a tool such as `edit_document`, then immediately runs the read tool again to confirm that the changes were applied correctly. The inspector is the browser-based testing tool included in the Python MCP SDK.